**Does a Claude Tag domain entry default to "allow" if I only send hosts?**

*I assumed that listing a host was enough to allowlist it, so my draft payload has nothing but a `match` object.*

No, there is no default action. In the Claude Tag API (beta, Claude Enterprise organizations only), a domain entry belongs to a Bundle and needs two objects, both required. `match` selects the requests, and `action` says what happens to them: `{"type": "allow"}` makes an allow entry and `{"type": "block"}` makes a block entry.

```json
{
  "match": {"hosts": ["docs.example.com"]},
  "action": {"type": "allow"}
}
```

Notice that `action` is an object and not a bare string. When you search the API reference or read an error message, look for "Bundle Domain", which is the name both use for a domain entry.